Before an e-bike sharing company enters a new state, its two attorneys read court decisions on rider injuries, the local vehicle statutes and journal articles about both. The reading takes so long that little time remains for deciding what to advise. A developer offers to build a research helper.

Claude is suited to this part of legal research. It can quickly analyze large volumes of case law, statutes and legal commentary, and from that material it can identify relevant precedents, extract key legal principles and summarize complex legal arguments. The research goes significantly faster, leaving legal professionals free for higher-level analysis and strategy development.

The helper passes the collected material to Claude with three requests matching those abilities: relevant precedents, key principles and a summary of each argument. The prompt also asks for accurate citations, so the attorneys can verify each point.